Every experiment on a museum audio-guide writer leaves another agent version behind. Someone wants to hear how a different model describes one painting, so they edit the agent, run it once, and edit it back.

Claude Managed Agents (beta) has a form of the session's `agent` parameter made for such one-off trials. When creating the session, pass an object with `type: "agent_with_overrides"` instead of the agent ID string. A session is one instance of an agent running in an environment, and this object alters parts of the agent's configuration for that single session. It suits trying another model or granting one more tool without versioning the agent.

An override value replaces the agent's value completely. Granting an extra tool therefore means listing all the tools that the session should have in `tools`, and a `model` override swaps the whole `model` object.